A contractor is building a mobile app for a chain of repair shops. Technicians will join Zoom meetings from their iPhones and show their screens to a remote expert, and the client also wants resources loaded from a custom location. He needs to know whether the meeting wrapper has initialization settings for either job.

According to the iOS setup notes in the partner-built Zoom plugin (in the anthropics/knowledge-work-plugins repository), the Zoom Meeting SDK React Native wrapper supports three optional init fields, meaning values supplied at initialization:

- `bundleResPath`
- `appGroupId`
- `replaykitBundleIdentifier`

The notes list these among the things observed in the package's sample project, and say they are relevant for a custom resource path and for screen-share style setups. Both cases match the contractor's app, so these are the three fields for him to look at. All three are optional, so the wrapper does not list them as required for initialization.